**Who is responsible for upgrading a managed agent's model?**

You are. Although Anthropic runs the agent loop in Claude Managed Agents (beta), the choice of model stays as you set it, even when that model is heading for retirement. Waiting past retirement leads to 400 errors on session creation, failing turns in existing sessions, and scheduled deployments that stop starting sessions. Plan to update agents, create fresh sessions, and move deployments to new agent versions ahead of time. The date to work back from is the retirement date shown on the Model deprecations page.